**Checking which Anthropic products a retention agreement reaches**

Which products fall under a customer's zero data retention agreement with Anthropic is a question with its own article on privacy.claude.com. A customer who holds such an agreement can look it up in the Anthropic Privacy Center by opening the collection for API, Console, Team and Enterprise customers, named Commercial Customers. The title to look for is "I have a zero data retention agreement with Anthropic. What products does it apply to?"